**Why a stopped agent can still add cost**

An agent has refused or hit an error, yet its session continues to accumulate time. Open scripts explain this in Claude Managed Agents (beta) sessions with async tools. Scripts are the short pieces of code that the agent writes to make tool calls, and they can keep a session `running` after the agent halts. While they work, and possibly even while the server holds them paused, the session accrues session runtime.